The front desk of a busy hotel has one computer and one computer login, which the morning, evening, and night receptionists all use. Sami, who handles the hotel's IT, plans to give each of them Claude Desktop and expects their separate work accounts to keep their chats apart.

That won't be enough. The hotel manages Claude Desktop 3P, the setup that sends model requests to its own inference provider, through the Enterprise Admin Console. In this deployment, members who share a computer login see each other's conversations. The night receptionist would see what the morning receptionist discussed with Claude. The fix happens on the computer: before the first user signs in, Sami makes sure that each receptionist has their own computer login, and each person uses Claude Desktop from that login.